Working out what to change on a production line and carrying out those changes were two separate jobs in one roofing manufacturer's AI work. AI handled "the heavy lifting of figuring out what to change," while employees were the ones who made the changes on the plant floor. That account comes from David Humphreys, Chairman and CEO of TAMKO Building Products, who told Anthropic that AI did not replace the people who know the company's Columbus, Kansas, line.